**OpenAI SDK compatibility: release status and Anthropic's commitment**

OpenAI SDK compatibility carries the status stable on the Claude API platform. Its function is to let existing OpenAI SDK code call Anthropic models after a few edits, so that a developer can evaluate what those models can do. Anthropic intends the feature to stay fully functional and to avoid breaking changes. That intention has a limit in ranking: the reliability and effectiveness of the native Claude API take priority, and the feature is aimed chiefly at testing and comparison.